Eligible Claude Platform customers who have Access Transparency enabled get a verifiable, append-only record of their Access Transparency events, maintained for their organization by Anthropic. Code written against this record should allow for changes, because both the endpoints and the shapes of their responses may be revised while the feature remains in beta. The record is called the transparency log, and it comes as one component of Access Transparency.